# Reference: matching cloud provider status codes to Claude Code authentication errors

When Claude Code runs against AWS or Google Cloud, the authentication error it prints depends on which provider answered and with which HTTP status. This table covers three of those messages.

| Provider response | Leading phrase in Claude Code | Meaning |
| :- | :- | :- |
| 401 from Claude Platform on AWS | `AWS credentials expired or invalid` | The AWS session token expired or was rejected |
| 401 from the Mantle endpoint | `AWS credentials expired or invalid` | The AWS session token expired or was rejected |
| 403 from your AWS provider | `AWS authentication failed` | On Amazon Bedrock, an expired token or an authorization denial |
| 401 from Amazon Bedrock | `AWS authentication failed` | Typically something else in the request path, such as a corporate proxy |
| 401 from Google Cloud's Agent Platform | `Google Cloud credentials expired or invalid` | The Google Cloud credentials expired or were rejected |

A 401 does not carry the same meaning everywhere. Claude Platform on AWS and the Mantle endpoint signal an expired security token with a 401, and Agent Platform signals credential expiry the same way. Amazon Bedrock is the exception: it doesn't use 401 for an expired token, which is why its 401 appears as `AWS authentication failed` and not as `AWS credentials expired or invalid`.

To look up a message, read only its opening words. Each of the three continues with an action hint in the middle, and Claude Code varies that hint with your setup. The leading phrase is the stable part, so two messages with different hints and the same opening phrase are the same error.